Choosing a voice for a customer reply starts with the situation. Technical answers and billing or account questions both call for a Precise tone. An outage or issue calls for Urgent, an escalation for Executive, a late delivery for Accountable and bad news for Candid. Routine updates stay Professional, while wins and good news are Celebratory. This mapping is the tone spectrum in the `/draft-response` skill of Anthropic's customer-support plugin, found in anthropics/knowledge-work-plugins.